An engineer at a logistics firm, Marcus, has two chats open in VS Code with long jobs running behind them. His company asks him to sign in to its centrally managed account. He wants to know whether the chats will let those jobs finish first, and how he will tell what was interrupted.

They will not wait. Claude Code 2.1.336 changed the VS Code extension so that open chats restart after a sign-in to an Enterprise Admin Console organization, meaning an organization managed in Anthropic's Enterprise Admin Console, without waiting for background tasks. A notice names the tasks that stopped.

Marcus therefore has two options. He can let important background tasks finish before he signs in, or he can sign in right away and read the notice to learn exactly which tasks ended, so that he knows what to start again.